An unencrypted RSA private key of 2048 bits or more and its certificate, placed together in one PEM file, make up one of the files that Claude Code's self-hosted Agent Proxy requires. The certificate needs a subject key identifier, permission to sign certificates, and this extension, which marks it as a certificate authority (CA):

```
basicConstraints=critical,CA:TRUE
```

This combined file is the interception CA, the authority with which the proxy signs certificates for the hosts that sessions reach.